An architect at a design firm on a Claude Team plan installs a vendor's package for looking up building materials. Claude still can't reach the materials catalog, and the vendor's service is nowhere to be found in the directory.

The package is a plugin, and it references a remote MCP server by URL. When that MCP URL isn't in the directory, the user first adds it as a custom connector from the plugin's page, and it is then labeled as custom.

The plan decides who takes that step. On Team and Enterprise plans, an Owner adds the connector for the organization, and members then connect with their own account. The architect therefore asks an Owner at the firm to add the custom connector, and afterward connects using her own account.